**The `resumption` field on pause, max-tokens and timeout stops**

`resumption` is a field of three `stop_details` objects in the beta Claude Messages API: those of type `pause_turn`, `max_tokens` and `server_timeout`. Its type is `BetaStopDetailsResumption`, and it states whether the stop has a token. With `type: "available"`, a `token` string is included that can continue the turn. With `type: "unavailable"`, the stop has no token. The two shapes are:

```json
{"type": "available", "token": "..."}
```

```json
{"type": "unavailable"}
```